The developer for an online shop wants a mail button to look up data from an outside web service before replying to a customer. He also wants a record to read when a run goes wrong.

Both needs are covered by `ActionContext`, the object that action handlers receive in Anthropic's Email Agent Demo. External APIs are called with `context.fetch(url)`, and the response can then be read as JSON. Logging uses `context.log(message, level)`, where the level is `"info"`, `"warn"` or `"error"`. These entries are visible in the server logs, so that is where he would look for them.

```typescript
const response = await context.fetch("https://api.example.com/data");
const data = await response.json();

context.log("Info message", "info");
context.log("Warning message", "warn");
context.log("Error message", "error");
```